# SDK client or raw HTTP? Who does which job on Claude Models on Google Cloud (Anthropic managed)

Either approach reaches the same endpoints. The difference is how much URL and token handling you write yourself.

## The URL

Most Claude API endpoints sit under the first prefix below. Routes under `/v1/organizations/`, `/v1/user_profiles` and `/v1/compliance/` sit under the second, which names no workspace.

```text
https://claude.googleapis.com/v1/projects/{project}/locations/global/workspaces/{workspace}/invoke
https://claude.googleapis.com/v1/projects/{project}/locations/global/claudeOrganization/invoke
```

Over raw HTTP, picking the right prefix is your job. The SDK client, currently in beta, builds the base URL from the project, location and workspace ID, and its latest version selects between the two prefixes on every request. That selection applies when you have not set a base URL, for example through `ANTHROPIC_GOOGLE_CLOUD_BASE_URL`.

## The token

The SDK client resolves your Google credentials. With cURL or another HTTP tool, you fetch the Bearer token from Application Default Credentials (ADC) yourself. On a machine with the gcloud CLI, `gcloud auth application-default print-access-token` prints it. Tokens are short-lived, so generate one when you need it and don't store it.

## Existing code

A Claude API SDK sample moves over with a new import and a new constructor. In Python:

```python
from anthropic import AnthropicGoogleCloud

client = AnthropicGoogleCloud()

message = client.messages.create(
    model="claude-sonnet-5-6",
    max_tokens=1024,
    messages=[{"role": "user", "content": "Name three prime numbers."}],
)
print(message)
```

The `messages.create` call, here to Claude Sonnet 5.6, is written exactly as for the Claude API.

## Choosing

The SDK client suits code that already uses a Claude SDK or that mixes workspace and organization routes. Raw HTTP suits a one-off check from a terminal, or a language with no SDK client.